Help desk tickets at a consulting firm say only that "Claude tried to fix my slide and it didn't work." The technician has been asking people for screenshots.

With Office agents telemetry flowing to a custom OpenTelemetry collector, available to Claude Enterprise organizations and to Amazon Bedrock, Google Vertex AI or gateway deployments, she can find failures herself. Every tool call produces an `agent.tool_execution` span with a boolean `tool.success`. When a call fails, the span also includes `tool.error_type`, an error classification.

The span's events, which are timestamped markers attached to it, show how far the call progressed: `tool_init`, `tool_run`, `tool_result` and `tool_error`. The `tool_error` event carries an `error_type` attribute. Filtering for `tool.success` equal to false and grouping by `tool.error_type` gives her a list of the most common failure kinds.